A team's specialized utilities for deployment, testing or code generation are reachable by Claude Code, which inherits the full environment, yet Claude still has to be told which ones to use. Anthropic's guide of November 25, 2025 suggests writing down each tool's name, its basic usage, the occasions for invoking it, whether `--help` documentation exists, and sample invocations for complex tools. That documentation belongs in the project's CLAUDE.md file.